Opus 5.6, Sonnet 5.6 and Fable 5.2 arrived in Anthropic's ClaudeForFoundationModels project (repository anthropics/ClaudeForFoundationModels) at the same time, on 2026-12-21. A developer who wants to know which release introduced any one of these three models gets the same answer in each case, because a single release brought in all of them. That release was version 0.2.4.